`error.details.error_code` is the field in the response body that holds the endpoint-specific error code when Validate Plugin Marketplace Archive fails with one of its own errors. The endpoint, `POST /v1/organizations/plugin_marketplaces/validate_archive`, tests an uploaded marketplace `.zip` for synchronization into claude.ai, and the codes it places in that field are `unsupported_charset` (HTTP 400) and `sandbox_egress_restricted` (HTTP 403). It belongs to the Plugins API, available only to Claude Enterprise organizations, not to Claude Platform (Claude Console) organizations or those with HIPAA readiness enabled.